**Worked example: Claude skips the last rules in a subdirectory CLAUDE.md**

A developer starts Claude Code at a repository root, on a version from v2.1.309 onward and with a 200K context window. Claude follows the first half of `services/billing/CLAUDE.md` but not the conventions at the bottom.

**Step 1: Does the per-file limit apply?** It covers instruction files that load on demand:

* `CLAUDE.md` and `CLAUDE.local.md` in a subdirectory of the directory where Claude Code was started, and the files they import with `@path`
* rules files in a subdirectory's `.claude/rules/`
* path-scoped rules in the project's `.claude/rules/` or in `~/.claude/rules/`

The billing file belongs to the first group.

**Step 2: What is the limit?** A 200K context window allows 40,000 characters. A 1M context window allows 200,000 characters on Claude Opus 4.6 and Claude Sonnet 4.6, and 150,000 characters on later models. This session's limit is 40,000.

**Step 3: Count the characters.** In Bash or Zsh:

```bash
wc -m services/billing/CLAUDE.md
```

Suppose the count is 52,000.

**Step 4: Interpret the count.** The file is over the limit, so Claude received only its start, followed by a note to read the rest with the Read tool. The later instructions stay out of context until Claude chooses to read them. Versions before v2.1.309 didn't apply this limit to on-demand files.

**Step 5: Fix it.** The developer can trim the file, or move about 15,000 characters into a rules file. Each rules file counts against the limit on its own, so both pieces then fit. Had the count been under the limit, the cause would lie elsewhere.